**The five general-purpose error codes from SEP-3415**

`NotFound`, `Forbidden`, `ResourceExhausted`, `Unsupported` and `CallbackEndpointError` are the five new error codes in the MCP Events extension proposal (SEP-3415, created 2026-10-05). They are general-purpose: named for reuse across MCP and not scoped to events. Each conveys its specifics through a typed `data` payload, and future SEPs SHOULD reuse them and not introduce overlapping codes. The numbers `-32023` to `-32027` assumed that `-32020` to `-32022` were the only codes allocated when the SEP was accepted, and were provisional until then.